# Runbook: switching incognito chats on and off in Claude Desktop on 3P

**Scope.** Claude Desktop on third-party platforms (3P), version 20.10192.0 or later. An incognito chat doesn't show up in the user's history or search, and Claude doesn't use memory in it. The controlling key, `incognitoChatsEnabled`, is off unless you set it.

**Before the change**

- Confirm that your organization isn't obliged to keep users' conversations. The app deletes incognito chats and they can't be recovered, so the key should remain unset where conversations must be kept.
- Bring all devices to 20.10192.0 or later. An earlier version doesn't recognize the key.

**Turn it on**

```json
{
  "incognitoChatsEnabled": true
}
```

**Verify.** On an updated device, go to the home screen and find **Use incognito**, the ghost icon at the top right. Selecting it begins an incognito chat. Tell users where the icon is when you announce the feature.

**Roll back.** Turn the key off again, and expect three results:

1. Users can no longer begin new incognito chats.
2. Incognito chats that are open at that moment continue.
3. The app still deletes those open chats, for example when it quits or restarts or when the user signs out.

Rolling back therefore doesn't preserve conversations that began as incognito chats.